**Q: I just started using Anthropic's small-business plugin for my shop. How does its inventory planner work out how many units I should reorder?**

The inventory-planner skill, part of the small-business plugin in the GitHub repository anthropics/knowledge-work-plugins, sizes a reorder in two steps:

```
target    = (60 + lead_time_days) × sizing_velocity
order_qty = target − stock_on_hand − units_on_order
```

Here `sizing_velocity` is the 28-day sales velocity, meaning units sold in the last 28 days divided by 28. The skill also tracks a 7-day velocity, but it never sizes an order on that rate when it runs hotter. The first line sets how much stock is needed to cover 60 days plus the lead time. The second subtracts what is already on the shelf and what is already on order.